A research lab's project channel in Slack has been quiet for months. When Hana, the lab manager, returns to it and mentions `@Claude` about an equipment order, she receives a notice that the legacy Claude in Slack bot is retired.

The notice means this channel still uses the **Legacy (disabled)** version rather than Claude Tag, the product that answers `@Claude` mentions in Slack channels and DMs. It is one of the replies that need an admin to resolve.

Hana should contact the Claude admin, meaning whoever manages her organization's Claude account at claude.ai. That person often isn't the Slack administrator, and whoever set Claude up in the workspace can tell her who it is. She passes along the notice and refers the admin to the entry titled "The legacy Claude in Slack bot is retired".